**Warming the cache without a throwaway reply**

Some Claude API applications fill the prompt cache by asking for a single output token and discarding it, using `max_tokens: 1`. A cleaner request exists: it generates nothing, leaves nothing to discard, bills zero output tokens and clearly signals that warming is its purpose. That request sets `max_tokens: 0`. Prefer it whenever the request permits, keeping in mind that certain settings, such as `stream: true`, cause a zero-token request to be rejected.